The spec step of Anthropic's Claude Code, Level 2 workshop is listed as "Spec the whole project." During it, Claude Code interviews the participant and turns the participant's goal into a spec. That spec is split into pieces, and every piece comes with its own acceptance criteria.